# Self-test: access and authentication for the Tunnels API

Cover the answers and try each item. All of them concern MCP tunnels on Claude Platform.

**1. An automation job holds an Admin API key. Which `/v1/tunnels` operations can it perform?**
None. Creating, listing and archiving tunnels, registering CA certificates, and revealing or rotating the tunnel token all demand an access token from Workload Identity Federation (WIF) that carries the `workspace:manage_tunnels` scope.

**2. Write the headers that accompany every call.**

```
Authorization: Bearer <token>
anthropic-version: 2026-10-21
anthropic-beta: mcp-tunnels-2026-06-22
```

The bearer value is the token returned by the WIF exchange.

**3. A job sends `mcp-tunnels-2026-05-19` to `/v1/organizations/tunnels`. Is it broken?**
It is deprecated but functional. That path, that beta header and the scope `org:manage_tunnels` form the previous Admin API surface, which keeps working during a migration window.

**4. How many things change when that job migrates?**
Three: the path becomes `/v1/tunnels`, the beta header becomes `mcp-tunnels-2026-06-22`, and the WIF token scope becomes `workspace:manage_tunnels`.

**5. A colleague manages a tunnel in Claude Enterprise. Can they copy the headers from item 2?**
They cannot. The token and headers above are for Claude Platform, and a Claude Enterprise tunnel comes with separate tunnel credentials.

**6. What comes before any of this for a team new to the feature?**
A request for access, because MCP tunnels on Claude Platform are in research preview.